# Decision guide: which path should a Claude Code hook read?

The JSON that Claude Code sends to a hook, a handler run on a lifecycle event, contains four paths. Pick one by what the script needs to know.

| Your need | Field | Condition |
| :- | :- | :- |
| Where Claude is working right now | `cwd` | Reflects the moment the hook is invoked |
| The directory the session works from | `session_root_dir` | v2.1.359 or later |
| Claude's temporary working files | `scratchpad_dir` | v2.1.257 or later |
| The conversation so far | `transcript_path` | May trail the current turn |

**A location that survives `cd`.** Choose `session_root_dir`. It is an absolute path, for instance the session's worktree, and it holds steady after Claude changes directory. The exception is a subagent with a worktree of its own, where `cwd` is the field to read.

**A basis for blocking.** You can use `session_root_dir`, with two cautions. Claude is able to move the session itself, so the value doesn't demonstrate that you approved that directory. Versions before v2.1.359 omit the field, so a hook that blocks on it should treat absence as a reason to block as well.

**Temporary files.** Look in `scratchpad_dir` for the session's scratchpad directory. Plan for a missing value, which happens when the session has no scratchpad or when the temp directory is unavailable.

**Earlier conversation.** Open the conversation JSON at `transcript_path`, knowing that the latest messages of the turn in progress may not have reached the file when your hook fires.

**The turn's final answer.** None of the four paths is the right choice. Attach the hook to `Stop` or `SubagentStop` and read `last_assistant_message`, which carries the final assistant text of the turn.